**Troubleshooting: retention settings on the Amazon Bedrock `bedrock-mantle` endpoint**

These entries apply to AWS accounts that have zero data retention (ZDR) for end customers on Claude models. Such accounts use the retention mode `none`, under which Amazon Bedrock blocks any model that would store requests or responses. Accounts and projects that serve Claude Fable are an exception: their mode stays unchanged, and the Anthropic account team advises on them.

**A project still has its old mode after the account was set to `none`.**
A mode set on a `bedrock-mantle` project overrides the account's mode. Find each project with its own mode and change it too. If the project was set up for Enterprise Frontier Safeguards, ask your Anthropic account team before changing it.

**You need the way to set the account mode on `bedrock-mantle`.**
Open AWS's data retention guide, find "Set account-wide data retention in a specific Region", and send that request with `none` as the mode.

**The model check can't find one of your models.**
The request under "Check a model's effective mode and allowed modes" exists only on `bedrock-mantle`. A missing model might be one that Bedrock offers only on the other endpoint, `bedrock-runtime`. You test that model after the mode has been set.

**The check finds the model, but `allowed_modes` doesn't list `none`.**
Stop here. Leave the mode as it is and contact your Anthropic account team. The presence of `none` in `allowed_modes` is the sign that your account can use a model with ZDR, and this check belongs before the mode change.